**Walkthrough: routing frames by type in a Python Inference hooks server**

An AI security server for Inference hooks (Claude Enterprise only) receives signed requests called frames and must return a verdict for each. This Python router runs after signature verification. `handlers` maps each top-level `type` that the server supports to a function of your own.

```python
def decide(frame: dict, handlers: dict) -> dict:
    if frame.get("source", {}).get("application") == "config-test":
        return {"action": "allow"}
    handler = handlers.get(frame.get("type"))
    if handler is None:
        return {"action": "allow"}  # unknown event type
    return handler(frame)
```

The first branch answers the synthetic prompt that **Test connection** sends. Anthropic also uses that prompt to check for recovery after the circuit breaker, which suspends enforcement following sustained webhook failures, has tripped. It is signed, has no user content, and needs a normal answer even from a files-only server. The prompt from **Test connection** isn't counted toward the breaker.

The second branch handles a new event type. An unfamiliar field can be skipped, but an unfamiliar frame is still a request waiting for a verdict. Returning an error status would register as a webhook failure, and enough of those trip the breaker, so the server allows the frame.

That fallback has a cost. If `handlers` has no entry for the file frame, every file lands in the second branch and is allowed. Ship the file rules first, and only then have an Owner turn on **Check files**.

Inside each handler, read the fields you know and pass over the others; an unrecognized field or block type is never grounds to reject a request. A tool's arguments in `input` are different. They aren't protocol fields, so a scan must cover them all, however unfamiliar their keys look.